**Q: If I resume an old Claude Code session in the background, do I get the same session or a duplicate?**

It depends on whether something is already running that session. Claude Code 2.1.257 changed this command:

```bash
claude --resume <session-id> --bg
```

When nothing is running the session, the command continues it under its own ID. Before that release, it silently started a copy. Copies can still be made, but from 2.1.257 a copy is announced, so you are told when you have one. For an idle session, you get the original back with the session ID that you passed on the command line.